**Where does a top-level `cache_control` land in a thread?**

*Python SDK. No block is marked, so what gets cached?*

On Claude API message threads (beta), the API applies it to the last cacheable block of that request's `messages`. Sent on every request, it makes each turn read the earlier conversation from the cache and write the new turn. Below, `first` is the previous response:

```python
second = client.beta.messages.create(
    model="claude-opus-5-6",
    max_tokens=1024,
    cache_control={"type": "ephemeral"},
    messages=[{"role": "user", "content": "Can I change my delivery address?"}],
    thread={"type": "continue", "previous_message_id": first.id},
    betas=["message-threads-2026-08-12"],
)
```

It is a fixed field: a value that differs from the create request returns a 400 error, `thread_fingerprint_mismatch`. It also takes one of the 4 breakpoints a request with `thread` may carry. Nothing is cached until the conversation, `system` and `tools` together reach the minimum cacheable length.